**Worked example: unpacking a mean score in the Binder Gauntlet back-test**

The PD-L1 back-test for the Binder Gauntlet skill runs each protein through three programs with five seeds each, keeps the best seed's ipSAE (interface confidence), and averages the three into "all three". Four rows show what that single number conceals.

| Protein | ESMFold2, fast | ESMFold2, full | Protenix | All three |
|---|---|---|---|---|
| Natural PD-1 | 0.81 | 0.82 | 0.85 | 0.83 |
| BMS-936559 Fv, heavy–linker–light | 0.78 | 0.68 | 0.46 | 0.64 |
| DBL1_03 | 0.02 | 0.66 | 0.33 | 0.34 |
| Top7 (presumed non-binder) | 0.17 | 0.11 | 0.44 | 0.24 |

**Natural PD-1** looks unanimous, yet its Protenix value rests on one seed of five. Avelumab's variable region (Fv) has the same weakness, with one or two seeds depending on orientation. DBL2_02 and the engineered PD-1, by contrast, were placed on all five seeds by all three programs.

**BMS-936559** counts among the five of nine known binders that scored with the binder anchors, but no Protenix seed placed this construct; its best was 0.46.

**DBL1_03** is marginal. Only full ESMFold2 placed it, on all five seeds (0.57–0.66). It is the sixth binder above every negative, by 0.10.

**Top7** shows why averaging matters. Protenix was the noisiest program on negatives, with best seeds of 0.44, 0.42 and 0.33, so the back-tests credit the clean separation to the mean and to no single program. The two antibody-format negatives averaged 0.01 and 0.15, in line with the rest.

One further limit applies to every high value. "Recognised" means only that a confident interface was output. The predicted avelumab, BMS-936559 and DBL2_02 complexes were not compared with PDB 5GRJ, 5GGT or 7XAD; a DockQ calculation would say whether the poses are right.